The Fable and Mythos models in the following table have always-on adaptive thinking in the Claude API. Claude determines when and how much to think, and thinking cannot be turned off.

| Version | Claude Fable ID | Claude Mythos ID |
| --- | --- | --- |
| 5.2 | `claude-fable-5-2` | `claude-mythos-5-2` |
| 5.1 | `claude-fable-5-1` | `claude-mythos-5-1` |
| 5 | `claude-fable-5` | `claude-mythos-5` |

On all six, thinking depth is steered with the `effort` parameter in `output_config`.